A junior associate reviewing an ad wonders what happens when the firm's research database turns up almost nothing on an obscure state rule. The marketing-claims-review skill, in the `product-legal` plugin of Anthropic's claude-for-legal repository, answers with a rule called "No silent supplement." If the configured legal research tool returns few or no results for the applicable standard, Claude is to report what was found and stop. It is not to fill the gap from web search or model knowledge without asking.

Claude states the number of results and that coverage appears thin, then offers four options: broaden the search query, try a different research tool, search the web, or flag as unverified and stop. Web results are tagged `[web search — verify]` and should be checked against the issuing authority before relying on them. The reason given is that a lawyer decides whether to accept lower-confidence sources.